**I assumed the Zoom plugin's knowledge base sync pipeline was only for teams whose web sync had stopped working. Is that the idea?**

That's narrower than what it covers. In the partner-built Zoom plugin for Claude, found in the GitHub repository anthropics/knowledge-work-plugins, the "Virtual Agent Knowledge Base Sync Pipeline" use case names three situations. One is that your source-of-truth knowledge base is kept in another CMS (content management system). Another is that web sync alone is not enough for the structure of your content, which is about fit rather than a breakage. The third is that you need ingestion and update automation that you can repeat. All three concern content that lives outside Zoom and must stay synchronized for Zoom Virtual Agent responses.